**`MessageStream` `headers` and `status` in the Ruby SDK**

`MessageStream` in the Anthropic Ruby SDK gained `headers` and `status` methods in version 1.13.0, released 2025-10-29. The same version added handling of thread interrupts in the core HTTP client. A month before, version 1.10.0 (2025-09-29) had exposed response headers for both streams and errors.